When a protocol's primary endpoint is survival, time to progression or another time-to-event measure, Claude is directed to approach the sample size through patterns in similar trials and to include a disclaimer. The stated reason is that the skill's sample size calculator may not support this endpoint type. That fallback appears in Step 4, "Clinical Protocol Operations and Statistics", of the clinical-trial-protocol skill in Anthropic's anthropics/healthcare repository.